A financial analyst on a Claude Pro plan plans to let an agent watch his accounts and build a financial model, and he wants to know whether that draws on a separate allowance. It does not. Claude Duet, Anthropic's proactive agent app, shares the plan's usage limits with the rest of Claude. It also uses those limits differently than a typical conversation does, in two ways. Its background checks, the looks it takes at connected accounts every few hours, count toward the limits. Larger tasks, like building a financial model or a deck, require more model turns and background work. The analyst should therefore expect that both the monitoring and the big project come out of the same usage limits as his ordinary chats with Claude.